A contractor helping an energy-reporting software company shares her screen to show two gaps in the Claude Console. She finds no way to flag a customer as qualifying for Anthropic's safeguards program and no place to manage keys.

Both controls belong to offering Enterprise Frontier Safeguards (EFS), and both depend on the Organization Admin role, so her role is the first thing to check. Each control has a second condition:

| Missing control | Also check | If it is still missing |
| --- | --- | --- |
| **EFS eligible** | The organization accepted the EFS terms | Ask the Anthropic account team |
| **Encryption keys** | **Organization** is selected on the **Data retention** page | Ask the account team or contact support |

For **Encryption keys**, that escalation applies once a day has passed since getting access to EFS.